Console-created `environment_variable` credentials for Claude Managed Agents vaults (beta) come with header injection on and body injection off. A client that carries its secret in the request body, as a form-encoded token request does, therefore sends the literal placeholder, and the service answers with its own authentication error. The Claude Console form lets you enable body injection while creating the credential. For one that already exists, apply this update:

```json
{"injection_location": {"body": true}}
```